`system.message` is not a valid entry in the `initial_events` of a Claude Managed Agents session, even though the `initial_events` of a scheduled deployment does accept it. For a session, this array of events sent at creation allows exactly two types: `user.message` and `user.define_outcome`. Its length is also limited, to a maximum of 50 events in one create request.